**Q: My MCP server launches from a command and wants an API key. Where does the key go in the Claude Agent SDK?**

Put it in the `env` field of that server's configuration, next to `command` and `args`. Most MCP servers need authentication to reach external services, and `env` carries API keys, tokens and other credentials to them. In TypeScript:

```typescript
mcpServers: {
  "api-server": {
    command: "npx",
    args: ["-y", "<MCP_SERVER_PACKAGE>"],
    env: {
      API_KEY: process.env.API_KEY
    }
  }
}
```

In Python:

```python
mcp_servers={
    "api-server": {
        "command": "npx",
        "args": ["-y", "<MCP_SERVER_PACKAGE>"],
        "env": {"API_KEY": os.environ["API_KEY"]},
    }
}
```

Each version reads `API_KEY` from your application's environment and hands it to the server. `<MCP_SERVER_PACKAGE>` is a placeholder for the server's package name.